**Camera, microphone, location and clipboard write lost to embedding**

An MCP App that needs the camera, microphone, location or clipboard write should weigh that before embedding a website. When Claude allows an origin for a view, those four features are unavailable to the view and to its embedded sites. Moving them to a view with no `<iframe>` isn't dependable. A connector with a Connectors Directory listing should plan for its other views to go without them once the listing allows an origin, and a custom connector added by URL should plan the same for all views. Requesting the features in `_meta.ui.permissions` doesn't restore them.